**Keeping context and organization across a Claude financial analysis**

A financial analysis in Claude runs over many prompts, from data retrieval through analysis to a final deliverable, so it helps to keep the work and its background material together. Earlier analyses and style guides are examples of reference documents worth uploading at the outset. The place for them is a project created for that analysis. Setting up this project workspace comes before the first retrieval prompt, and the required data integrations should be enabled by then as well.